The log loader at a podcast-hosting service keeps a hard-coded list of event kinds and throws away anything else. It reads the entire Compliance API Activity Feed on Claude Platform, yet the team's dashboard shows nothing when an administrator records that a security setting is an accepted risk.

The list is the likely cause. That event is a Security posture activity with type `org_security_control_attestation_updated`, and the loader was never taught that name. A handler for the full feed should pass through any `type` or field value that it does not recognize. In Python, with the team's own `parsers` table and `forward` function:

```python
def handle(activity):
    parser = parsers.get(activity["type"])
    forward(parser(activity) if parser else activity)
```

Field values need the same treatment. These activities carry `control`, `action` and `status`, with values such as `directory_sync_enabled`, `attested` and `accepted_risk`. An unfamiliar value in any of them should be forwarded unchanged.